**Q: We run on Claude Platform on AWS. Do I just send my Anthropic bearer token to api.anthropic.com to attach a file to a session?**

No. On Claude Platform on AWS, the beta Add Session Resource call uses a regional AWS host, and Anthropic's example signs it with AWS credentials through curl's `--aws-sigv4` option:

```bash
curl https://aws-external-anthropic.$AWS_REGION.api.aws/v1/sessions/$SESSION_ID/resources \
    -H 'Content-Type: application/json' \
    -H 'anthropic-version: 2026-10-21' \
    -H 'anthropic-beta: managed-agents-2026-04-01' \
    --aws-sigv4 "aws:amz:$AWS_REGION:aws-external-anthropic" \
    --user "$AWS_ACCESS_KEY_ID:$AWS_SECRET_ACCESS_KEY" \
    -H "x-amz-security-token: $AWS_SESSION_TOKEN" \
    -H "anthropic-workspace-id: $ANTHROPIC_AWS_WORKSPACE_ID" \
    -d '{
          "file_id": "file_011CNha8iCJcU1wXNR6q4V8w",
          "type": "file",
          "mount_path": "/uploads/receipt.pdf"
        }'
```

Your access key and secret go in `--user`, the session token goes in `x-amz-security-token`, and the workspace is named by the `anthropic-workspace-id` header. The `anthropic-version` header, the `anthropic-beta` header and the JSON body match the api.anthropic.com example.